Fable, Mythos, and Haiku models are supported by Claude Managed Agents (beta), nine IDs in all.

- Fable: `claude-fable-5-2`, `claude-fable-5-1`, and `claude-fable-5`.
- Mythos: `claude-mythos-5-2`, `claude-mythos-5-1`, `claude-mythos-5`, and `claude-mythos-preview`.
- Haiku: `claude-haiku-5-5` and `claude-haiku-4-5-20251001`.

Opus and Sonnet models are supported too, in addition to these three families.